**Inference profiles on Amazon Bedrock**

An inference profile on Amazon Bedrock automatically routes a request to a region where the chosen model is hosted. It solves the problem that not every model is available in every AWS region. A profile knows the regions that carry its model, such as us-west-2 and us-east-2, and AWS sends the request to the right one even when your client connects from somewhere else. With a profile, you don't have to track which Claude models live in which regions.